**Readiness checklist: automating Managed Agents on Claude Platform**

Work through these items before a repository of Managed Agents resources goes into regular use. Most of them involve `ant`, the Anthropic CLI.

1. **Pick a credential.** Claude Platform accepts API keys, interactive OAuth login and Workload Identity Federation (WIF). Record which of the three each person and each pipeline uses.

2. **Check the file layout.** `ant apply` expects a layout that is defined per resource kind, and it works out each file's kind by inference. Confirm that every file follows the layout for the kind you intend.

3. **Verify cross-file links.** Files handled by `ant apply` can reference each other by path. Recheck those paths after moving or renaming a file.

4. **Account for the lock file.** `ant apply` uses `claude-lock.json`, and `--lock-file` is among the command's flags.

5. **Review the remaining flags.** The command also takes `--dry-run`, `--yes`, `--force`, `--prune` and `--upgrade`. Learn what each one does before adding it to a script.

6. **Follow the CI setup.** `ant apply` has a documented continuous-integration setup, so start the pipeline from it.

7. **Decide whether Terraform takes part.** Terraform can manage Claude Platform resources and can import existing ones. The credentials it requires vary with the resource kind, so revisit item 1 for each kind it will manage.

8. **Rehearse session inspection.** Practice with `ant beta:sessions connect`, the interactive session viewer, including its keybindings and its allow-or-deny prompt for tool calls. If you use the local viewer that `--web` provides, read its URL and lifetime rules first.